Cases that drew a complaint frequently turn out to be the most valuable inputs for evaluating a Claude application. Finding them starts with asking whether the team has a tracker or channel that gathers such complaints. Whatever accumulates there can supply inputs to run the app against and grade. The `/claude-api build-eval` workflow groups this material as bug reports, support tickets and "this went wrong" examples, and places it ahead of hand-written and synthesized inputs.